`[agent token removed]` is the text that a self-hosted Claude Managed Agents server substitutes when an MCP server repeats an agent identity token in its answer. That token is the short-lived JWT the server signs to name an agent on MCP calls. Whether the MCP server entry uses `auth` or `agent_token_header`, the Managed Agents server hands the token neither to the model nor to the worker, the component that runs the agent's shell and file tools.